A `THREAT_MODEL.md` file feeds both the Discovery and Triage steps of Anthropic's find-and-fix loop for securing code. One way to produce it starts with a draft drawn from code, CVEs and git history (bootstrap), which a system owner then refines by answering Shostack's four questions: What are we building? What can go wrong? What are we doing about it? Did we do a good job? (interview). The tool that runs both steps is the threat-model skill, which accompanies Anthropic's May 2026 guide "Using LLMs to secure source code".